A QA tester used to ask Claude Code to list and start the shortcuts she had saved in her browser extension, then pull page data with JavaScript. Now Claude can't start the shortcuts, while a 40,000-character script result appears straight in the conversation.

Both effects come from Claude Code 2.1.319 (November 6, 2026) and its built-in Claude in Chrome tools. The release removed `shortcuts_list` and `shortcuts_execute`, which listed and started shortcuts saved in the extension. Any prompt of hers that depends on those two tools needs rewriting without them.

The same release improved `javascript_tool`: results of up to 60,000 characters stay in the conversation instead of being saved to a file. Her 40,000-character result is under that limit, so there is no saved file to look for.